**Q: My agent's findings sometimes contain newlines and odd characters, and they wreck my grep scripts on the log. Any tidy way to handle that?**

Flatten each field before logging it. The Claude Cookbook scheduled repository reviewer (Claude Agent SDK, Python) passes free-text findings through a `clip()` helper. It replaces unprintable characters with spaces, collapses whitespace, and cuts anything longer than 400 characters to 400, adding a trailing "..." to mark the cut. Each field then stays on one bounded log line that other tools can grep.

```python
from typing import Any

TEXT_LOG_CHARS = 400

def clip(text: Any) -> str:
    printable = "".join(char if char.isprintable() else " " for char in str(text))
    flat = " ".join(printable.split())
    return flat if len(flat) <= TEXT_LOG_CHARS else flat[:TEXT_LOG_CHARS] + "..."
```